Pre-approval and post-approval requirements for both small molecule and biologic drug products make up the coverage of one regulatory connector in the Claude marketplace. Its content is Clarivate's global regulatory CMC (chemistry, manufacturing and controls) material, and the connector that brings it to Claude over the Model Context Protocol is the Cortellis CMC Intelligence MCP.